**Recommended file result for `view`**

`view` with a file `path` asks your Claude API memory tool handler for that file's text. The recommended reply opens with "Here's the content of {path} with line numbers:". Every line then gets its number, starting at 1, right-aligned in a field 6 characters wide and padded with spaces. A tab separates the number from the content.

```text
Here's the content of /memories/notes.txt with line numbers:
     1	Hello World
     2	This is line two
```